**Reviewing a PR that sends only `type` and `advisor` for a coordinator agent**

*The author says the minimal payload is cleaner and unchanged fields don't need resending. Should I approve?*

Request changes. In Claude Managed Agents (beta), when an agent's `multiagent` block has the `coordinator` type, every setting that the update leaves out takes its default. The minimal payload would swap the advisor (the second model the agent consults) and reset whatever else was configured in that block.

The correct approach is to retrieve the agent, take the complete `multiagent` block as returned, change only the advisor's model, and send all of it back. The author may be thinking of the `multiagent_20261001` type, where `type` plus `advisor` is enough and the other settings are kept. That shortcut doesn't apply to `coordinator` blocks.